Visitors to a science museum chat with a guide that runs on Claude Haiku 5.5. The code is simple: a fixed system prompt, a fixed set of tools, and a message list to which each question and reply is added exactly as exchanged. Hearing that this model verifies earlier reasoning, the developer asks what must be rebuilt.

Nothing has to be. The check is preserved thinking, in which the Claude API compares each replayed `thinking` block's `signature` with the system prompt, tools and earlier messages in the request. An integration that changes nothing already sent never notices it. The condition includes indirect changes, so the developer should confirm that no helper re-renders the system prompt, that the tool list doesn't grow mid-chat, and that messages survive the app's own types without loss. If all of that holds, the museum guide is unaffected.